`BetaComplianceSettings` is the object returned by the Claude API's beta Update Compliance Settings endpoint (`POST /v1/organizations/compliance_settings`). A successful request comes back with HTTP 200. In the example below, `state` shows the Compliance API as enabled, `type` is `compliance_settings`, and `access_transparency` has the type `disabled`.

```json
{
  "state": {
    "type": "enabled"
  },
  "type": "compliance_settings",
  "access_transparency": {
    "type": "disabled"
  }
}
```